# Worked example: from prospect profile to finished proposal in Claude Managed Agents

A sales team wants a proposal for Meridian Health, a fictional prospect, from a coordinator agent that delegates to subagents. The run uses Claude Managed Agents (beta) through the Python SDK, with `BETAS = ["managed-agents-2026-04-01"]`.

One teammate researches on the web, and the team runs in a cloud environment whose networking is unrestricted:

```python
env = client.beta.environments.create(
    name="proposal-meridian",
    config={"type": "anthropic_cloud", "networking": {"type": "unrestricted"}},
)
```

Assume that `session` was then created for the coordinator in this environment. The request goes in as a `user.message` event, and a stream reports progress:

```python
client.beta.sessions.events.send(
    session.id,
    betas=BETAS,
    events=[{
        "type": "user.message",
        "content": [{
            "type": "text",
            "text": "Build a proposal for Meridian Health. Estimate 600 seats at "
                    "heavy usage. Write to /mnt/session/outputs/proposal.md.",
        }],
    }],
)

with client.beta.sessions.events.stream(session.id, betas=BETAS) as stream:
    for ev in stream:
        if ev.type == "session.thread_created":
            print("started:", ev.agent_name)
        elif ev.type == "agent.thread_message_received":
            print("heard from:", ev.from_agent_name)
        elif ev.type == "session.status_idle":
            break
```

Three event types drive the loop. The first announces a spawned thread, the second announces a teammate's report, and the third ends the watch.

The coordinator saves the document with its `write` tool, and the event log records that call together with its input. The text can therefore be read from the `agent.tool_use` event whose `name` is `"write"` and whose `file_path` matches:

```python
proposal = ""
for ev in client.beta.sessions.events.list(session.id, limit=1000, betas=BETAS):
    if ev.type == "agent.tool_use" and ev.name == "write":
        if ev.input["file_path"].endswith("proposal.md"):
            proposal = ev.input["content"]
            break
print(proposal)
```